`client.messages.batches.create(requests=requests)` submits a list of requests to the Claude Message Batches API from the Anthropic Python SDK and returns a batch object. The `id` attribute of that object identifies the batch in later calls: `retrieve()` takes it to report the batch's status, `results()` takes it to yield outcomes, and `cancel()` takes it to stop the batch.

```python
batch = client.messages.batches.create(requests=requests)
print(f"Created batch: {batch.id}")

batch = client.messages.batches.retrieve(batch.id)
print(batch.processing_status)
```